**When Claude asks before using a site in the user's browser**

A site blocked by the admin is always off limits, and a site that Anthropic rates as high-risk always brings a question before each action, whatever the mode. For other sites reached through the Claude in Chrome extension in Claude Desktop on third-party (3P), the user approves each site when the mode is neither bypass permissions mode nor **Auto mode**. Starting with version 19.28495.1, tasks match Code sessions and skip the question for most sites in **Auto mode**.